`ANTHROPIC_ENVIRONMENT_KEY` holds the environment key that the `cma-server-admin` admin CLI prints when it creates an environment on a self-hosted Claude Managed Agents server. The server honors this key for every session in that environment, which is more access than a per-session container needs. Do not pass the variable into a session's container. Hand the container the work item's secret instead, a credential that the server accepts for that single session only.